# Five Mistaken Beliefs About Managed Agents Sessions

Each belief below concerns Claude Managed Agents, a beta feature used with the header `managed-agents-2026-04-01`.

**"A finished session ends up `terminated`."** It ends up `idle`, the status for an agent awaiting input. The `terminated` status is reserved for a session that hit an unrecoverable error or was archived.

**"Transcripts vanish when the agent stops working."** Sessions are stateful resources, and a transcript stays until you delete it. Managed Agents is not eligible for zero data retention (ZDR). The single exception is self-hosted Managed Agents under Legacy ZDR.

**"I can rewrite the system prompt with an update."** The agent's configured `system` field holds for the whole life of the session. What remains possible, on models that support it, is sending a `system.message` event to append system-level guidance while the session is under way.

**"Blocking a domain in one session blocks it for the agent."** Changes to the domain filters `allowed_domains` and `blocked_domains` made mid-session take effect for the rest of that session. They are not written to the underlying agent.

**"If the session is `idle`, an agent update will go through."** An open workflow run blocks it with a 400 error, whether the run is executing or paused. Sending `user.interrupt` won't clear the way, since a run survives an interrupt. Two things do work: ask the agent, in a `user.message`, to stop its runs, or wait for every run to end and then send the update.